A Slack channel can have an `slch_...` ID and saved Claude Tag settings while Claude is still absent from that channel in Slack. After the Python code below runs, the ID exists and the instructions are stored, but Claude has not been added to the channel by the call.

```python
client = anthropic.Anthropic()
channel = client.beta.organization.claude_tag.slack_channels.create(
    slack={"workspace_id": "T01ABCD2EFG", "channel_id": "C05HJKL6MNP"},
    settings={"instructions": "Answer in the language of the question."},
)
print(channel.id)
```

That is the scope of `slack_channels.create` in the Claude Tag API, the Claude Enterprise beta for managing Claude as a Slack teammate.